**Turning a general-purpose agent into a specialized one**

No model can fully possess the procedural knowledge of every domain or task, according to the skill-creator guide preserved in Anthropic's plugin-dev plugin for Claude Code. The guide's answer is to hand Claude something like an onboarding guide for the particular domain, so that a general-purpose agent becomes a specialized one. That material travels as a modular, self-contained package of specialized knowledge, workflows and tools, and the package is called a skill.